A/B test results in a Brevo account have a tool of their own for Claude, named `campaign_analytics_get_ab_test_campaign_result`. Email campaigns have three more: two with get in the name, `email_campaign_management_get_email_campaigns` (plural) and `email_campaign_management_get_email_campaign` (singular), and one with create in the name, `email_campaign_management_create_email_campaign`. These four tools are listed on the Claude marketplace page for the Brevo plugin, which links a user's Brevo account to Claude.